A game-localization agent on the Claude API works through long batches of dialogue, and at some point a setting that breaks its prompt cache must change. The developer figures the request that triggers compaction (the step that stops a long loop from carrying its whole history forward) is the ideal moment.

That is one request too early. The triggering request still contains the full conversation, so a change there writes all of it to the cache again. In Anthropic's measurement on an earlier model, this cost nearly as much as changing mid-session. The cheapest point was the next request, the first after the compaction.

One caveat applies to Claude models that run the prefix check: editing the system prompt or `tools` can return a 400 error even at that break. Those edits belong in `messages`, where the platform supports it.